Because a response to a subpoena almost always needs individualized review by counsel, a template for one is only a starting framework and should not be treated as the final response. This warning appears in the legal-response skill (`/legal-response`) of Anthropic's Legal Productivity Plugin, which covers four kinds of subpoena or legal process document: an acknowledgment of receipt, an objection letter, a request for extension and a compliance cover letter.